**Flights and hotels in LetsFG compared**

LetsFG, a plugin in the Claude marketplace, handles both flights and hotels. The two sides differ in what LetsFG claims for them and in the tools that serve them.

**Headline claim**
- *Flights:* the claim is breadth. The user asks Claude in plain words, and LetsFG says it searches every airline in the world, including low-cost carriers, plus the major booking sites and travel agencies.
- *Hotels:* the claim is price. LetsFG says its last check compared 15 well-known Paris and New York hotels against a major booking site, with identical dates and guests and with taxes included. It reports being cheaper on all 15, typically by 20%.

**Hotel details on display**
Hotel options come with photos and reviews, information on breakfast and free cancellation, and the total to be paid.

**Tools that mirror each other**
- Results: `get_flight_results` and `get_hotel_results`
- Details: `get_flight_details` and `get_hotel_details`
- Presentation: `present_flight_options` and `present_hotel_options`
- Booking: `book_flight` and `book_hotel`
- Existing bookings: `get_flight_booking` and `get_hotel_booking`

**Tools found on one side only**
- *Flights:* `search_flights`, `search_flights_flexible_dates` and `find_airports`
- *Hotels:* `resolve_hotel_city` and `cancel_hotel_booking`

Five tool names thus have a counterpart on the other side, while three are specific to flights and two to hotels.